**Suppose someone got onto the host running our tunnel stack. What's the worst outcome, and who has to report it?**

The serious case is an attacker who obtains your tunnel token together with one of your TLS private keys. Holding both, they could impersonate your proxy, the component in your network that terminates inner TLS, and read MCP request payloads.

Under the shared responsibility model for MCP tunnels on Claude Platform (research preview), protecting tunnel tokens and TLS private keys is up to your organization, and each should be handled as a high-value secret. Reporting sits with you as well: if you suspect a breach, your organization is responsible for notifying Anthropic.